**I'm new to this plugin. When Claude closes my Zoho Books month, how does it know which currency to show and whether to suggest tax prep at the end?**

It checks the business context first. If that context does not already carry the country, currency and fiscal year start, the Zoho Books reference for the month-end-prep skill in Anthropic's small-business plugin tells Claude to read them from the connector's `get_organization` call at the start of the close. The fields are `country_code`, `currency_code` and `fiscal_year_start_month`. Claude then applies them to every amount, to the thresholds, and to the decision on whether Step 9 of the close offers `/tax-prep`. The governing rule is kept in the plugin's `shared/currency-and-locale.md` file.